Raina, MagicSchool tools and MagicSchool AI providers are three things that play no part in generating content when an educator saves a lesson plan or activity from Claude to MagicSchool through the import-only connector. This exclusion is stated in the Claude marketplace listing for MagicSchool AI, which describes the MagicSchool Connector as using none of the three for content generation.